The QuickDesign skill includes a worked example of splitting a script for Seedance 2.0. A 60-word script equals 30s of speech at 2 words per second. The first split at a sentence boundary gives 28 words (14s, 560 credits) and 32 words, but 32 words would need 16s, which exceeds the 15-second limit. That part is re-split into two segments of 16 words, each 8s and 320 credits. The total is 14s + 8s + 8s = 30s for 1200 credits, compared with 1800 credits if each segment were rounded to 15s.